**Q: gen-test example skill: how does it get its target, and what steps does it run?**

The target arrives through `$ARGUMENTS`, the placeholder that holds whatever the user passed when invoking the skill. In the `gen-test` example from the skills reference of Anthropic's claude-code-setup plugin for Claude Code, the body of SKILL.md opens with that placeholder and ends with four numbered steps:

```
Generate tests for: $ARGUMENTS

1. Analyze the source file
2. Identify functions/methods to test
3. Generate tests matching project conventions
4. Place in appropriate test directory
```

Claude is told to study the file first, then pick out the functions or methods that need tests, then write tests in the project's style, and finally put them in the right test directory. Between the opening line and the steps, the file also links to sample unit and integration tests.